`token_endpoint` is the required HTTPS URL where a Claude Tag `oauth2_jwt_bearer` credential's signed JSON Web Token is exchanged for an access token, such as `https://login.example.com/oauth2/token`. The URL can't include an IP address, a username, a query, or a fragment. Claude Tag makes the exchange request rather than Claude, so the endpoint's host can be left out of `allowed_hosts`. This field belongs to the Claude Tag API, which is in beta for Claude Enterprise organizations only.